A game studio's tool generates quest dialogue, and its developer plans an on/off switch for the spending limit: off while writers brainstorm, back on when they finish. He also hopes to cap some runs that began with no limit.

Neither plan works with session budgets in Claude Managed Agents (beta). A `budget` is a session's cost cap. Setting it to `null` in UpdateSession, `POST /v1/sessions/{session_id}`, removes it, but removal is one-way. A budget can also never be added after creation, so any session that needs one must receive it at CreateSession, `POST /v1/sessions`.

He can keep control by creating sessions with a budget and raising it for brainstorming instead of removing it. Lowering it later is allowed if the new value exceeds the consumed list cost. Requests need `anthropic-beta: managed-agents-2026-04-01`.